**Matching drill: values and their places in a Keycloak realm**

Setting: Keycloak accepts workload authorization grants from a self-hosted Claude Managed Agents deployment whose issuer URL is `https://agents.example.com`. The realm's issuer URL is `https://keycloak.example.com/realms/tickets`, and the MCP server is at `https://tickets.example.com/mcp`. Decide where each value belongs before reading the answers.

A. `https://keycloak.example.com/realms/tickets`
B. `https://tickets.example.com/mcp`
C. `wimse://agents.example.com/issuers/default/agent/` followed by an agent ID
D. `managed_agents`
E. **Signed JWT**
F. 30 seconds

**Answers**

A goes in the **Custom audience mapping** on the **Advanced** tab of the deployment's client, which maps the provider to the realm's issuer URL.

B goes in **Included Custom Audience**, in the **Audience** mapper of each client scope. A and B are both audiences and aren't interchangeable.

C is a grant's `sub`, entered as **User ID** when a user is linked to an agent. It's the deployment's issuer URL with `wimse` replacing `https`, plus the path shown. A tenant ID from the operator would replace `default`.

D is the only allowed value of the claim `platform`. Grants alone carry that claim, so requiring it stands in for the `typ` check that Keycloak omits. A client profile's `jwt-claim-enforcer` executor sets the limit, and a client policy applies the profile, with the provider listed in its `identity-provider-alias` condition.

E is selected on the **Credentials** tab of the deployment's client. That client also has **Client authentication** on, no flow besides **JWT Authorization Grant**, and the key set imported on **Keys** as a **JSON Web Key Set**.

F belongs in no field. It's a precondition: the clocks of Keycloak and the deployment's servers differ by less than that. The other preconditions include an `https` Keycloak URL without a redirect and having the deployment's issuer URL and key set file ready.